Switching off mid-turn advice for a Claude Managed Agents (beta) agent requires saying so in the update, because an update that never mentions the advisor preserves it. For an agent whose multiagent type is already `multiagent_20261001` (not the older `coordinator` type, which is handled differently), the update carries:

```json
{"multiagent": {"type": "multiagent_20261001", "advisor": {"type": "disabled"}}}
```

The part that turns the advisor model off is `"advisor": {"type": "disabled"}`.